**How do I choose between the system account picker and the browser for the local Microsoft 365 connector's sign-in in Claude Desktop on 3P?**

Use the `microsoftAuthBroker` configuration key. It decides whether sign-in uses the OS identity broker, which shows the system account picker on Windows and macOS, or the browser. It has three values:

* `auto`, the default, uses the broker where it is available and the browser otherwise.
* `disabled` always uses the browser.
* `required` makes sign-in fail when the broker is unavailable instead of opening the browser.

Set `required` only once every device receiving the configuration runs Claude Desktop 1.49585.0 or later, and note that Linux doesn't support it. Device-based Conditional Access policies block browser sign-ins unless the browser provides the device identity.